# Configuration review: remoteFileDownloads for Claude Desktop on Linux

**Proposed change** to `/etc/claude-desktop/managed-settings.json`, alongside the existing settings. On these devices, Claude Desktop is the only program that can reach the build hosts.

```json
{
  "sshHostAllowlist": ["*.dev.example.com"],
  "remoteFileDownloads": "all"
}
```

The author's note reads: "Let people download what they need. We can see what they took in the logs, and switch to `none` to lock files away if necessary."

**Comment 1: `all` is risky on these devices.** The key selects which files users can download from an SSH host or a WSL Code session, and `all` means any size and any type that the app doesn't refuse. With no other program able to reach the host, this value hands users a bulk export path. The recommended setting here is `limited`, placed where users can't edit it.

**Comment 2: the logs won't name the files.** Neither Claude Desktop's logs nor its telemetry list what was downloaded. `ssh.log`, in the device's logs directory, shows which hosts the app connected to. Under `all` it adds the size and duration of each copy.

**Comment 3: `none` doesn't lock files away.** It stops downloads only. A user can still open the files in Claude Desktop, and Claude can still read them. Restricting access means reviewing the SSH user's rights on the host.

**Comment 4: check versions first.** The key requires Claude Desktop 5.1231.0 or later. Earlier releases don't read it and offer at most what `limited` allows, so they wouldn't honor `none`. On earlier Windows and Linux versions, a policy with this key can also turn off other settings, so update every device before deploying.

**Revised change:**

```json
{
  "sshHostAllowlist": ["*.dev.example.com"],
  "remoteFileDownloads": "limited"
}
```